Ingrid coordinates training for an engineering department. Several engineers have asked to spend work hours studying the Model Context Protocol (MCP), and she has started drafting her own test questions so that the study ends with a check of understanding and something to show for it.

Before writing more, she should look at the Claude Academy course "Model Context Protocol: Advanced Topics", which already includes both. The 11-lesson course closes with a quiz titled "Assessment on MCP concepts", found in its last section, "Assessment and next steps". The course also offers a completion badge.

Ingrid can point the engineers to the course and have them work through "Core MCP features" and "Transports and communication". They then finish with the "Assessment on MCP concepts" quiz.